`reschedule-scope.md` is a reference file belonging to the daily-production-report skill in Anthropic's Claude for Manufacturing plugin, which lives in the anthropics/claude-plugins-official GitHub repository. Its opening instruction to Claude reads "Load this before proposing any schedule move." The file sits at `plugins/claude-for-manufacturing/skills/daily-production-report/reference/reschedule-scope.md`. According to its README, the plugin is a reference implementation that is not actively maintained or monitored, and it is provided AS IS, without warranty.